A farming cooperative reviews every change to Claude's Slack instructions in pull requests. Regional managers still tweak the wording directly, and the developer has written a bot that messages anyone whose edit differs from the repository.

The bot only reacts after the fact. The repository's values reach Slack through the Claude Tag API (beta, Claude Enterprise organizations only), which configures Claude Tag, Claude acting as a teammate in Slack channels. Ordinarily the API, claude.ai and Slack all write to the same settings, and the most recent change takes effect. Claude Tag read-only mode is the feature for heading off hand edits to settings that code manages.

Its coverage has a limit: read-only mode stops most manual changes, not all of them. The developer should keep comparing stored settings with the repository by auditing them through the same API.